**Q: Who can query which teams in Common Room's manager-report skill, and how would an admin cover the whole workspace?**

According to the manager-report skill in the partner-built Common Room plugin, managers can query only the teams they manage and those teams' sub-teams. Anything else is denied, and Claude is told to say so plainly if a request fails that way. Admins and owners can query any team.

A whole-workspace report starts from objectType `Persona`, the object under which teams are listed. The skill has Claude list Personas with no filter and a limit of 1000, then pass every id whose `parentId` is null. The skill lives in Anthropic's knowledge-work-plugins GitHub repository.